**A conversation about duplicate-looking rows**

Priya was loading data from the Claude Code Analytics API, the Admin API's daily report of Claude Code usage, when she called Marco over.

"One email address shows up three times on the same date. Should I deduplicate?"

"Compare the other columns first," Marco said. "What do `terminal_type` and `is_remote` say?"

She checked. Two rows had `is_remote` set to `false`, one with `vscode` and one with `tmux`. The third had `is_remote` set to `true`.

"Then nothing is duplicated. `terminal_type` tells you which terminal or environment Claude Code ran in, and `is_remote` separates remote sessions, marked `true`, from local ones, marked `false`. The API writes a record for each combination of dimension values. That developer worked in three combinations, so you have three records."

"I wanted commits per person."

"Add them. If `core_metrics.commits_by_claude_code` reads 12, 4 and 1, the day's figure is 17. Do the same for `pull_requests_by_claude_code`."

"Can I label the column 'commits made today'?"

"That would overstate what it measures. The field counts git commits created through Claude Code's commit functionality, and the pull request field counts PRs created through its PR functionality. Put 'through Claude Code' in the label."

Priya scrolled right. "`subscription_type` is empty on all three. A loading error?"

"Not necessarily. It holds the subscription type reported with the usage, `enterprise` or `team`, and it's `null` when there isn't one. It's also one of the values that can split an actor's day into more records, along with `customer_type`. An API key is treated the same way as a user, so sum those rows too."